**Which ID goes first: the store or the memory?**

When a Python SDK call targets one existing entry in a Claude Managed Agents memory store (beta), that entry's ID is the first argument and the store follows as `memory_store_id=`. This pattern covers `retrieve()`, `update()` and `delete()`. Adding a new entry is different: the store ID leads, followed by `path` and `content`, which is the signature of `create()`. Below, `store` is the memory store:

```python
mem = client.beta.memory_stores.memories.create(
    store.id,
    path="/notes/todo.md",
    content="Review the build script.",
)
retrieved = client.beta.memory_stores.memories.retrieve(
    mem.id,
    memory_store_id=store.id,
)
```